# Briefing for the approver: what the final save sets in motion

You've been asked to sign off before an Organization Admin turns on Enterprise Frontier Safeguards (EFS) for a workspace on Claude Models on Google Cloud (Anthropic managed). EFS is in beta. Four things deserve a question from you.

**"Are we attaching our own key?"** If the admin picked a customer-managed key under **Encryption key**, saving or creating the workspace attaches it for good. Ask whether someone has read the limitations of customer-managed keys, because the time to do that is before the save.

**"Will a PHI checkbox appear?"** It depends on our agreements. An organization that already has EFS access sees a required checkbox about protected health information (PHI) when it has both a Legacy Zero Data Retention (ZDR) arrangement and a Business Associate Agreement (BAA) with Anthropic. The Claude Console shows it for every workspace on which EFS is turned on, so a second workspace brings it back. EFS isn't covered under a BAA, and PHI must not be sent to an EFS workspace.

**"Who reviews traffic afterward?"** Saving with our bucket makes the Console switch Anthropic Human Review off for the workspace, and under EFS it is always off. When that takes effect, the small, specialized team at Anthropic no longer reviews the workspace's new prompts and responses. Reviewing the Safety Cases that Anthropic sends becomes our job, so ask for the reviewers' names.

**"Who watches the bucket?"** The 7 days allowed for a response run from the moment Anthropic sends a Safety Case. Ask how the bucket will be monitored and who is told when a case arrives.